**Mintlify: A Self-Updating Documentation Platform**

Mintlify is a knowledge platform. Companies use it to create and share documentation and internal knowledge with three audiences: their customers, their internal teams, and AI agents. On the Claude Marketplace (claude.com/marketplace), it is listed as a "Self-Updating Documentation Platform" powered by Claude, with the stated aim of giving customers and their AI agents accurate answers from documentation that updates itself.

Two parts of the product run on Claude: an assistant and an agent. Mintlify's listing assigns each a purpose. The assistant is there so that readers get clear answers, and the agent is there so that the docs keep up as the product changes. The listing also claims that every answer and every update stays grounded in the customer's own docs and API specs.

The agent accounts for the "self-updating" label. Mintlify describes it as always-on. It connects to the customer's code and to the context around that code, and when something changes, it drafts the matching documentation update. The draft arrives as a pull request, a proposed change that the customer reviews.

The assistant, called the Mintlify Assistant, faces the other way, toward the people who read the documentation. A reader asks it a question about the company's docs, and the answer comes back with links to the pages behind it, so the reader can open the documentation that supports the reply.